To see a complete Messages API response in the terminal, including `content`, `stop_reason`, `usage`, `id`, `model`, `type` and `role`, send one user message to `claude-opus-5-6` with a 1024-token maximum. This needs Anthropic's `ant` CLI installed and authenticated for the Claude API. The role and content go in `--message`, and the subcommand is `ant messages create`:

```bash
ant messages create --model claude-opus-5-6 --max-tokens 1024 --message '{role: user, content: "Hello, Claude"}'
```